For running Claude Code on Amazon Bedrock in region `us-west-2`, the example GitLab job declares these variables:

```yaml
  variables:
    AWS_REGION: "us-west-2"
    CLAUDE_CODE_USE_BEDROCK: "1"
```

Its rule, `$CI_PIPELINE_SOURCE == "web"`, makes it run when the pipeline's origin is `web`, and its container image is `node:24-alpine3.21`. These settings make up part of `claude-bedrock`, the adaptable Amazon Bedrock job example for Claude Code GitLab CI/CD, an integration that is in beta.